Dana's bakery dashboard shows four cheerful numbers: money spent, a huge view count, cheap clicks and lots of people tapping the ad. Custom cake orders have not moved, and she asks what the numbers are worth.

The diagnostics reference of the ad-manager skill, in Anthropic's Small Business plugin, lists what each metric answers and where it misleads:

- **Spend** tells what the campaign cost, and nothing on its own.
- **Impressions** count how many times the ad showed, but they reward cheap, worthless audiences.
- **Cost per click** is the cost of attention and says nothing about quality.
- **CTR** (click-through rate) shows whether the creative earns attention, but a great CTR to a bad landing page still produces nothing.

None of the four measures cake orders, which explains how all of them can look healthy to Dana while her sales stay flat.